**Briefing: payment and access control in the Scriptivox plugin for Claude**

*What is the plugin?*
Scriptivox is listed in the Claude marketplace as a way to transcribe meetings, interviews, podcasts and videos into text with speaker labels, which can then become minutes, show notes or subtitles.

*What does Claude do with a transcript?*
Once Scriptivox has transcribed a recording, Claude can read the result and write from it: minutes that name owners and due dates, show notes divided into chapters, or captions.

*Can Claude spend money through the plugin?*
Scriptivox's listing states: "Claude never pays for anything". When the account is connected on API credits, Claude can give the user a checkout link, and the user makes the payment on that page.

*Where can a user see what is connected?*
Each app connected to a Scriptivox account appears on that user's Scriptivox Connected apps page. The page shows when each app was last used.

*How can access be stopped?*
The same Connected apps page offers two controls. The user can switch AI access off, or can disconnect the app.